While debugging inside a session, Ingrid prints the proxy variable and sees a loopback address where she had configured the corporate proxy's URL. She suspects a broken deployment.

It's expected on a Claude Code self-hosted runner (public beta, Team and Enterprise plans) started with `--proxy-authorization-command` or `--proxy-authorization-file`, which require Claude Code v2.1.238 or later. With either flag, the runner starts a listener, a forward proxy on `127.0.0.1`, before registering with the control plane. If the listener can't start, the runner exits at startup.

The runner rewrites whichever of `HTTPS_PROXY` and `HTTP_PROXY` she set so that it points at the listener. That value reaches the runner, its lifecycle hooks, and every session, and the listener adds the `Proxy-Authorization` header on the way to her proxy. She won't find the token in runner logs, because the runner never logs the header value.